**The `CLAUDE_SDK_CAN_USE_TOOL_SHADOWED` warning**

`CLAUDE_SDK_CAN_USE_TOOL_SHADOWED` is a warning that a TypeScript Claude Agent SDK app can print. It signals that some tool calls can be approved without ever reaching the app's `canUseTool` callback. Reading the warning's text reveals which option approves those calls. No change is needed if the callback already receives every call the developer wants to check.